**Changing what blocked users see**

*When our security server denies a prompt, users get told to contact their admins. We'd love to point them to our exception form instead. Possible?*

Use **Custom blocked prompt message** in the Inference hooks settings for your Claude Enterprise organization. It accepts up to 500 characters, typically a contact or a place to request an exception, and is appended when your AI security server denies a request or a file. The user sees this layout:

```
<deny_reason from your server, when present>

<your custom text>
```

`deny_reason` is the explanation your server returns for that particular request, and a blank line separates it from your text. The admin wording you see now is the built-in default, used when no custom text is set. You can also turn the appended message off, which leaves only the `deny_reason`.